**Q: Why does an AI company need marketing cookies? What does Anthropic get from them?**

Strictly speaking, Anthropic doesn't need them to deliver its Services, and it says so: marketing cookies are not necessary for that. They serve three purposes on Anthropic's websites.

First, they help Anthropic market its Services more effectively to users whom Anthropic, its service providers and its business partners believe may be interested in using them. Second, they help provide Anthropic with aggregated reporting. Third, they help Anthropic know when marketing content has been shown to you.

You can control how and when your personal data is shared or used through Anthropic's privacy choices or by enabling global privacy controls in your browser.